**Intact `messages` restore reasoning on return to Claude Fable 5.1**

The `messages` array belongs to the client, and the Claude API never edits it when it drops `thinking` blocks that the current model cannot read. A client that preserves its history therefore gets all the reasoning back once Claude Fable 5.1 resumes after an older model's turn. This was observed through four turns: a Claude Fable 5.1 block created after the older model's turn is valid, and the chain of Claude Fable 5.1 blocks is undisturbed by another model having answered in between.